A marketing budget has to cover both long-term and short-term work. Brand marketing is the long-term side and performance marketing is the short-term side, and money within the budget should be allocated across the two. That guidance belongs to the Percentage of Revenue Method in campaign-plan, the skill that Anthropic's marketing plugin uses to generate campaign briefs when a user runs `/campaign-plan`.